Verified Ultra accounts on Claude don't have a five-hour limit. For them, a Fable limit reset from the Claude Fable 5.2 launch offers affects only the weekly limit, where it gives back usage spent on Fable 5.2, Fable 5.1, and Fable 5 and leaves usage of other Claude models unchanged. The second effect of a reset, refilling the whole five-hour window, applies only to accounts that have such a limit, so it does nothing on a verified Ultra account.